**Q: Claude fetched a web page during my API call. Where in the response do I find what it fetched?**

In a Claude Messages API response (`POST /v1/messages`), look in the `content` array for a block whose `type` is `web_fetch_tool_result`. That block carries a `tool_use_id` and a `content` field with one of two shapes. If the fetch failed, `content` has `type: "web_fetch_tool_result_error"` and an `error_code`. If it succeeded, `content` has `type: "web_fetch_result"` and gives you three things: the fetched `url`, a `retrieved_at` value (an ISO 8601 timestamp for when the content was retrieved, or null), and its own nested `content`, which is a `document` block. Check the inner `type` before reading anything else, and allow for `retrieved_at` being null.